**Pointing an override at one MCP tool on a Bedrock agent**

To configure a single tool from an MCP server, Terraform has to be told which tool is meant. For a Managed Agents agent on Amazon Bedrock, defined with the Anthropic Terraform provider (public beta) as `anthropic_beta_bedrock_agent`, that identification is a string between 1 and 128 characters long. Every entry in the `tools.mcp_toolset.configs` list must carry it, under the attribute `name`. The tool below is a stand-in for a real one.

```terraform
configs = [{ name = "example_tool", enabled = false }]
```